The classifier in Claude Code's auto mode, the model that reviews actions instead of the user, handles a sandboxed command and the hosts that command names in a single review. It judges the command and its hosts together. Once the hosts are approved, Claude Code itself checks the command's connections against that approved set, and it doesn't call the classifier again for those checks.